Customizing one of Anthropic's financial services plugins for Claude does not require writing code or setting up infrastructure. The plugins are file-based. Code is still possible where a skill needs it: executable scripts in Bash, Python, or JavaScript can be included with the skill. Those scripts go in an optional directory named `scripts/`.